# Remote sessions over SSH in Claude Desktop on 3P

Remote sessions over SSH are a feature of Code, the embedded Claude Code interface in Claude Desktop on third-party (3P), that lets users run Code sessions on another machine. The feature is off by default and stays off until an administrator allows hosts. The reason is that a session can send the inference credential to the host it runs on.